A puzzle-generation startup has an internal settings page with a dropdown for how hard the model should work. The developer validating that dropdown has seen the value written as a plain word in one config and as a small object in another, and she suspects that one is a bug.

Both shapes are valid in Claude Managed Agents (beta). The setting is `effort`, a field of the model config object passed as `model` on agent create. It takes a level string, one of `low`, `medium`, `high`, `xhigh` or `max`. It also takes an object of the form `{type: "<level>"}`. In Python:

```python
model={"id": "claude-opus-5-6", "effort": "xhigh"}
model={"id": "claude-opus-5-6", "effort": {"type": "xhigh"}}
```

Her dropdown should list those five levels, and her validator should accept either the string or the object.